# Decision guide: which Python Claude Agent SDK failure are you looking at?

The Python Claude Agent SDK runs the Claude Code CLI as a subprocess. The exception class narrows the problem, and the message usually settles it.

**Is it a `CLIConnectionError` that begins `Failed to start Claude Code:`?** The SDK found a file at the resolved CLI path but couldn't launch it. Whatever follows the colon is the operating system's own error. If you set `cli_path` in `ClaudeAgentOptions` and don't need a custom location, remove it, and the SDK finds a CLI itself, preferring the copy it bundles. The TypeScript SDK reports such launch failures with an error that has no SDK class, and its option to remove is `pathToClaudeCodeExecutable`.

**Is it a `CLIConnectionError` reading `Not connected. Call connect() first.`?** Your code called a `ClaudeSDKClient` method at the wrong time, either before the client connected or after it disconnected. Choose one of these patterns:

```python
client = ClaudeSDKClient()
await client.connect()  # before any other client method
```

```python
async with ClaudeSDKClient() as client:  # connects on entry
    ...
```

**Is it a bare `ProcessError`, such as `Command failed with exit code 1 (exit code: 1)`?** The Claude Code process exited with a nonzero code and reported no error result first. The message states the code twice, and the exception's `exit_code` attribute holds it.

**Is it a plain `Exception` at an exit where the CLI reported an error result?** Check your installed version. Before `claude-agent-sdk` 0.2.140, the Python SDK raised error-result exits as a plain `Exception` rather than as a `ResultError`, the class used for those exits from that version on.